**Our team comes out of every planning meeting with a pile of notes and nobody turns them into tasks. Could an agent connected to monday.com do that for us, and what similar chores can it take on?**

It can, according to monday.com's listing in the Claude marketplace. With the monday.com AI Connector, which brings monday.com's core capabilities to agents and AI assistants, an agent can convert meeting content into meeting tasks. The listing names several related jobs as well: creating a campaign brief, producing a sprint summary, performing request triage and monitoring SLA (service-level agreement) performance.